While a version that someone saved in claude.ai waits for its content scan, an upload to the same unpinned plugin through the Claude Enterprise Plugins API may be stored and not reach members. The situation is rare. Forcing the new version live has a lasting side effect: the plugin becomes pinned, and it cannot be unpinned in the API or in claude.ai. If that is acceptable, send the version's ID to `POST /v1/organizations/plugins/{plugin_id}` as `served_version_id`.